A custom Claude Code theme only has to list the colors it changes, since any color token left unlisted takes its value from the starting preset. In the theme's JSON file in `~/.claude/themes/`, the changed colors go in the `overrides` object as token-to-value pairs, and the starting built-in preset goes in the `base` string. The label that `/theme` displays comes from the `name` string, or from the slug (the filename minus `.json`) if `name` is absent. None of the three fields is required.

```json
{
  "base": "dark",
  "overrides": {
    "error": "#ff5555"
  }
}
```